Nothing prints in a ferry-timetable chatbot, although Claude has a sailings lookup to call. The developer wrote one `for await` over the TypeScript tool runner and looked for text fragments on each item that it yields.

A Claude API tool runner created with `stream: true` has two levels. Each item from the runner is one iteration, meaning one message in the exchange, delivered as its own stream. The events with the text live inside that stream. Reading them takes a second loop nested within the first.

```typescript
const runner = client.beta.messages.toolRunner({
  model: "claude-opus-5-6",
  max_tokens: 64000,
  tools: [getSailings], // defined with betaZodTool
  messages: [{ role: "user", content: "When is the next ferry?" }],
  stream: true,
});

for await (const messageStream of runner) {  // one iteration
  for await (const event of messageStream) { // its events
    if (
      event.type === "content_block_delta" &&
      event.delta.type === "text_delta"
    ) {
      process.stdout.write(event.delta.text);
    }
  }
}
```

Once consumed, a runner cannot be iterated again.